`--bedrock-region` is a flag of the Anthropic CLI (`ant`), added in version 2.15.0 on 2026-12-01, with `ANTHROPIC_BEDROCK_REGION` as its environment variable. As released, it sent requests to Amazon Bedrock in the named region and signed them with the credentials that the AWS default credential chain found. One exception applied: when `AWS_BEARER_TOKEN_BEDROCK` was set, its value went out as a bearer token and the requests weren't signed.

```sh
export ANTHROPIC_BEDROCK_REGION=<region>
```